After a long site visit, a field consultant faces hours behind the wheel and worries that the details she noticed will fade before she reaches a keyboard. A business analyst at Mid-Ohio Food Collective used that kind of drive as working time, in an account given by Mark Mollenkopf, the organization's Director of Software Engineering, in Anthropic's case study. The analyst spent several hours at a food bank in northeast Ohio. On his two-and-a-half-hour drive home he had a conversation with Claude in voice mode, which allows a spoken two-way exchange on a topic. "By Monday morning, he had a working prototype to send to me," Mollenkopf said. The case study sums it up as a food bank visit turned into a working prototype over one weekend.